**Q: My template has a PP&E tab and a DTA tab but no debt tab. I'm guessing the 3-statement-model skill doesn't expect every supporting schedule to be there. Am I right?**

You are. The 3-statement-model skill in Anthropic's anthropics/financial-services repository notes that not all templates include every schedule, and it has Claude identify which tabs exist. Its common names for supporting schedules are these:

- WC or Working Capital: the Working Capital Schedule.
- DA, D&A, Depreciation or PP&E: the Depreciation & Amortization Schedule.
- Debt or Debt Schedule: the Debt Schedule.
- NOL, Tax or DTA: the Net Operating Loss Schedule.

By that list, your PP&E tab typically holds depreciation and amortization, and your DTA tab holds the Net Operating Loss Schedule.